**Since Claude Approvals treats policy files as "protected," I figure nobody can loosen our policy without a second human signing off. Correct?**

Not quite. A policy file is a protected file in Claude Approvals, and a pull request that changes it can need a person with write access. That protection has two limits. The person can be the pull request's own author, so a second individual isn't guaranteed. A machine user, meaning a user account that a script or an agent drives, also counts as a person.

To ask for someone other than the authors and keep a known machine account out, a rule's seat can exclude both, where `acme-ci` stands for that account's login:

```yaml
seats: [{ count: 1, from: [humans, "!pr/authors", "!acme-ci"] }]
```